**The session budget has session scope only**

The session budget in Claude Managed Agents (beta) is one cap that every thread of a multiagent session draws on. Per-thread caps do not exist, so the amount cannot be split between the coordinator and its subagents. The budget's amount is in cents: "500" is $5. Each thread's consumption is priced at the model that served that thread, which means threads on differently priced models can use up different shares of the cap for the same amount of work.